**I'm budgeting input tokens for an async tools agent. Is it just the size of my tool results?**

Slightly more than that. With async tools on the Messages API, the Claude API inserts short text of its own into running results (the ones with `status: "running"`) and into late results (those you send afterward for the same call). That added text is counted as input tokens.

For late results there's a per-line cost: the API adds one or two tokens for every line of your output. A 500-line build log sent as a late result gains roughly 500 to 1,000 tokens from this. No code is needed to support it, since your application neither writes the added text nor parses it.